**Q: An NDA I'm reviewing has most of the usual exceptions but leaves out information we already knew. My understanding is that triage-nda's checklist doesn't ask for that one. True?**

That's mistaken. The screening checklist of the triage-nda skill in Anthropic's Legal plugin says all five standard carveouts, or exceptions to confidentiality, should be present, and prior possession is one of them. It covers information already known to the receiving party before disclosure. The other four are public knowledge (information that is or becomes public through no fault of the receiving party), independent development (without use of or reference to the confidential information), third-party receipt (rightfully received without restriction), and legal compulsion (disclosure required by law, regulation or legal process).